**How to add an asset with `/ip-legal:portfolio --add`**

Mode 3 of the portfolio skill, part of the ip-legal plugin in Anthropic's claude-for-legal repository, adds one asset at a time to the register file `portfolio.yaml`.

**1. Start the interactive add.**

```
/ip-legal:portfolio --add
```

**2. Answer ten questions.** The skill has Claude ask for:

1. Type: trademark, patent, copyright, design or domain
2. Jurisdiction
3. Mark or title, or invention name
4. Record owner
5. Key dates for that type: filing, registration, grant, priority, expiration
6. Number or numbers
7. Classes or claims count
8. Whether the IP management system tracks the asset under a docket ID
9. Outside counsel or foreign associate, if any
10. Business owner

**3. Keep the two owners distinct.** The record owner is requested because it matters for §8 filings (the Declaration of Use on a US trademark) and for assignments. The business owner is whoever the asset matters to, such as a product line or brand manager.

**4. Supply rules for an unfamiliar jurisdiction.** If the jurisdiction isn't built in, Claude is to ask four further questions: which maintenance events apply (renewal every N years, annual annuities, declarations of use or something else), what triggers the due date (filing, registration or grant date, national phase entry, or another anniversary), whether a grace period exists and at what cost, and whether a foreign associate or local agent manages the asset. The answers go under `custom_rules:` and apply to future assets in that jurisdiction.

**5. Let the entry be written.** After capture, the skill directs Claude to compute the next deadlines, run the custom rules flow from step 4 where needed, and append the asset to `assets:` in `portfolio.yaml`.